**From experience with the Anthropic Java SDK v2: a blank `anthropic.apiKey` property gets used as the key. Do I still need my guard code against that?**

Not in v3. Java v2's `fromEnv()` did use an empty value as the key or token. In v3 (API version `2026-10-21`), `fromEnv()` treats an empty key or token as unset, whether it comes from `ANTHROPIC_API_KEY`, `ANTHROPIC_AUTH_TOKEN`, or the `anthropic.apiKey` and `anthropic.authToken` system properties, which count as the environment. The lookup then continues to the next credential that is set.

The C# SDK v13 follows the same rule for its variables: an empty `ANTHROPIC_API_KEY` or `ANTHROPIC_AUTH_TOKEN` counts as unset.